Some agents must call internal services with no public route. Others work on data that has to remain inside a network, or must operate under an organization's own compliance and audit controls, with tools on hosts that the organization configures, logs, and audits. Any one of these three requirements points to the same option in Claude Managed Agents (beta): the self-hosted sandbox. Files and processes stay on your machines there, though tool results are still sent to the Managed Agents service.